Instructions for having Claude fill out a PDF form are kept in the research-agent demo of the GitHub repository anthropics/claude-agent-sdk-demos. They insist that the steps be done in their given order, and they tell Claude not to jump ahead to writing code. The document holding this procedure is FORMS.md, part of the demo's pdf skill, and it can be found at `research-agent/.claude/skills/pdf/FORMS.md`.